**Q: I'm new to the Zoom Apps SDK Layers API. My understanding is that a camera mode overlay is private, so only the person running the app sees it. Is that right?**

No, other participants see it too. According to the camera mode guide in the Zoom plugin of Anthropic's knowledge-work-plugins repository, camera mode affects only the individual user's camera feed, but everyone else in the meeting sees the overlay on that user's video. The limit concerns which video changes, not who can see the change. If you add a branded frame in camera mode, your colleagues see the frame on your video, and their own feeds are unaffected. Immersive mode, the mode the guide contrasts it with, has a wider scope: it controls the entire meeting view.